**Publishing a Rust MCP server the way Rust CLIs are published**

An author who wants an MCP server to reach users the way most Rust CLIs do publishes its source to crates.io and lets people install it with `cargo install`. The tradeoff is that each end user must have the Rust toolchain, `rustup`, before installing. In the MCP Registry, which is still in preview, this source-distributed path is the Cargo package type, written as `"registryType": "cargo"` in the server's `server.json` metadata.